**How does the Claude Code team plan work without long roadmaps?**

It uses what Fiona Fung, Director of Engineering for Claude Code and Claude Cowork, calls just-in-time (JIT) planning. At Code w/ Claude SF 2026 she compared it to JIT compiling and framed it as a question: "how do you do just the right amount at the right time?" It replaced the heavy pre-planning that made sense when coding time was expensive. The team's planning ritual moved away from design docs toward discussions in pull requests (PRs) or prototypes, and because the space moves fast, the team held few product reviews. The process she described had three steps: build a prototype, get a lot of internal users on it, and start acting on their feedback.